A knowledge-management lawyer at a mid-sized firm wants community skills examined closely before she installs them, and she wants the examination to start without her having to remember it.

Two separate sections of the profile in the Legal Builder Hub, a plugin in Anthropic's claude-for-legal repository, control this. QA strictness sets how aggressively `/skills-qa`, the hub's pre-install review, flags issues on a candidate skill. Its levels are lenient, middle and strict, and the same section records which failure-mode checks are on.

Skill install defaults is the other section. It sets the install scope, user or project, and whether `/skills-qa` runs automatically before install.

For her goal she runs `/legal-builder-hub:customize`, sets QA strictness to strict, and then, as a second change, turns on the automatic `/skills-qa` run under skill install defaults.